# Design note: placing workers on a separate VM

**Context.** Our team runs a self-hosted Claude Managed Agents server from the quickstart stack. Workers are the processes that execute an agent's built-in tools. The quickstart stack already creates an environment and runs workers for it, as the Helm charts do on Kubernetes, so adding our own is optional. We want workers on a separate machine.

**Isolation.** The agent receives an unrestricted shell that can read whatever the worker's user can. On the quickstart machine, that reach includes the keys in `.env`, which is why even local experiments are better on a disposable machine. Our worker VM will hold nothing we need to protect, and the server API key stays off it.

**Worker type.** The options match those for self-hosted sandboxes: `ant beta:worker` commands or SDK workers. A webhook-triggered design is ruled out, since a self-hosted server doesn't send webhooks.

**Address.** The admin CLI command `cma-server-admin bootstrap` creates the environment, and its `-base-url` flag takes the address that workers use to reach the server. `http://127.0.0.1:8400` suits only workers on the quickstart stack's machine. Ours need the `https` address of the TLS proxy in front of the server. Because the CLI calls that address too, we run it from a machine that can reach the proxy.

**Memory.** Our agents keep memory across sessions, so the workers we run get a writable `/mnt/memory` directory.

**Data movement.** Inputs and results travel through either the sandbox's working directory or the Files API.

**Open item.** The agents may later hand work to other agents through multiagent orchestration. Server settings can restrict or disable dynamic workflows, so we will review them first.